**Q: New to this. In Claude Desktop's `sshHostCommands`, how do I set the display name, my SSH key, and the folder I land in?**

Three fields in each entry handle that. `name` is required and is what the environment selector shows; keep it on a single line, 200 characters at most. `sshIdentityFile` is optional and points to your private key. Leave it out and Desktop relies on your SSH configuration or SSH agent. `startDirectory`, also optional, sets the default folder on the remote machine and must be `~` or begin with `/` or `~/`.

```json
{
  "sshHostCommands": [
    {
      "id": "devbox",
      "name": "Dev box",
      "command": "acme-dev create",
      "sshIdentityFile": "~/.ssh/id_ed25519",
      "startDirectory": "~"
    }
  ]
}
```

Replace `acme-dev create` with your own tool, which prints the host to connect to.